**Q: If my estimated tax summary from the Small Business plugin says "sole proprietor," that means Claude verified my business structure, correct?**

A: No. Anthropic's tax-season-organizer skill tells Claude to flag the business type as assumed, not confirmed. The type, such as sole proprietor or S-corp, appears in the YTD (year-to-date) snapshot, the second section of the quarterly estimated tax summary. That snapshot uses bold lines for three things: year-to-date net profit with its date range, estimated annual net profit annualized from the year-to-date figure, and the assumed business type. Business structure shows up again in the list of assumptions that ends the summary, and the whole document is labeled for review by your accountant.